**Q: My terminal often doesn't display images, and I'd like to send the model sweep results to a teammate. Does the eval-audit-and-sweep skill give me anything beyond PNGs?**

It does. Anthropic's eval-audit-and-sweep skill has Claude emit a self-contained `sweep_report.html` in addition to the PNGs. The file holds the per-cell data table (one cell is one model and parameter combination) and the three plots inlined as base64 images. The skill's reasoning matches your situation: terminal image rendering is unreliable across harnesses and clients, while an HTML file opens in any browser and is easy to share. The change is small. Each figure is written to an `io.BytesIO` buffer, encoded with `base64.b64encode`, and placed in an image tag:

```html
<img src="data:image/png;base64,...">
```